**Q: What does the `--check` flag on the claude-api skill's `build-report.mjs` do?**

It runs the trace lint and does not render the report:

```bash
build-report.mjs <flow> --check
```

The lint concerns the traces, which are the transcripts that your eval runner writes. The flag is handy when the full viewer's Transcripts tab shows signs of a bad format, such as one giant blob, missing turns, or raw `{"type": "tool_use", ...}` JSON in a text bubble. Change the runner's trace writer, run the lint, and then do a normal build to update `report.html`. Note that `build-report.mjs` is the full builder, which may not be on disk in every setup.